**What goes into the morning brief that Claude can send to sellers?**

Anthropic's Claude for sales page describes a daily brief produced by a scheduled Claude task. Each morning the task reads the seller's calendar, finds each external meeting, and sends a brief to Slack. Five things appear in that brief: bios of the attendees, the seller's last email threads, open opportunities in HubSpot, recent news about the company, and three talking points.